# Memo to the Java and Go service teams: networking conventions for Managed Agents

Both teams will soon create Claude Managed Agents cloud environments, the sandbox configurations that agent sessions run in. These are the conventions to follow.

**Status.** Managed Agents is in beta, with header `managed-agents-2026-04-01`. It is offered on the Claude API, Claude Platform on AWS and Claude Models on Google Cloud (Anthropic managed). Sessions are stateful, so a transcript persists until someone deletes it. The feature is not eligible for ZDR (zero data retention); the one exception is self-hosted Managed Agents under Legacy ZDR.

**Start closed.** `limited` networking with no other fields allows no hosts. Attached files, memory stores and GitHub repositories remain available to the session, so an agent that works only on those needs no host entries for them. Access widens through the host list and through two flags, one for package managers and one for MCP servers.

**Grant the minimum.** Use `limited` mode with an explicit host list, such as `["api.example.com"]`. Give the agent only the network access it requires, and audit the list regularly.

**Spell the fields for your SDK.**

| Python example name | Java | Go |
| --- | --- | --- |
| `allowed_hosts` | `allowedHosts` | `AllowedHosts` |
| `allow_package_managers` | `allowPackageManagers` | `AllowPackageManagers` |
| `allow_mcp_servers` | `allowMcpServers` | `AllowMCPServers` |

For the first two rows, PHP matches Java and C# matches Go. The MCP flag breaks that pairing: PHP writes `allowMCPServers` and C# writes `AllowMcpServers`, so all four SDKs spell it differently.